The GrowthBook MCP Server, offered as the Growthbook plugin in the Claude marketplace, has six tools that concern feature flags on the GrowthBook platform. Two begin with create, two with get, one with list and one with generate:

```
create_feature_flag
create_force_rule
get_feature_flags
list_feature_keys
get_stale_feature_flags
generate_flag_types
```